**I'm writing a validator for conversation history and keep seeing `server_tool_use` blocks. What shape are they, and can `name` be anything?**

The name comes from a fixed list. In the Claude Messages API, a `server_tool_use` content block has an `id` matching `^srvtoolu_[a-zA-Z0-9_]+$`, an `input` object, and a `name` with one of seven values:

- `web_search`
- `web_fetch`
- `code_execution`
- `bash_code_execution`
- `text_editor_code_execution`
- `tool_search_tool_regex`
- `tool_search_tool_bm25`

The block may also carry optional `cache_control` and `caller` fields. An ordinary `tool_use` block is looser: its `name` is a string of 1 to 200 characters, and its `id` pattern doesn't require the `srvtoolu_` prefix.